**Porting a Claude API client to Rust. What goes on the request so I get readable thinking summaries back?**

In the Claude API Rust SDK (the `anthropic` crate, currently in beta), extended thinking is configured with the `thinking` setter on `MessageCreateParams`. Build a `ThinkingConfigAdaptive` for adaptive thinking and set its display mode to `ThinkingDisplayMode::Summarized`. Both types come from `anthropic::types::messages`.

```rust
use anthropic::types::messages::{
    MessageCreateParams, MessageParam, ThinkingConfigAdaptive, ThinkingDisplayMode,
};

let params = MessageCreateParams::new(
    "claude-opus-5-6",
    [MessageParam::user("Plan a migration from REST to gRPC.")],
    16000,
)
.thinking(ThinkingConfigAdaptive::new().display(ThinkingDisplayMode::Summarized));
let message = client.messages().create(params).await?;
```

Use the constructor and setters as shown, because struct literals don't compile in this SDK. The thinking settings a request can use differ by model, so check what your model accepts before you reuse this configuration with another model ID.